**Why a coordinate pipeline sets `"oversized_image": "error"`**

`"transformations": {"oversized_image": "error"}` marks an image block in a Claude Messages API request as one that must not be scaled on the server. Its use is in pipelines that resize images beforehand so that Claude's pixel coordinates match the sent file. That preparation holds only while the sizes stay right. Two changes can undo it without notice: images arriving from a new source, and a switch to a Claude model on a different resolution tier. With the mark in place, either change produces a visible error when it would lead to a resize.